**Our security team wants to know what stops the proxy in a Claude Platform MCP tunnel from being steered toward arbitrary addresses. Is anything built in?**

Yes. MCP tunnels on Claude Platform (research preview) include SSRF protection in the proxy, the component that forwards tunnel requests to your upstream MCP servers. The proxy limits which addresses it will dial. With the default configuration, that means only the three RFC1918 private ranges: `10.0.0.0/8`, `172.16.0.0/12` and `192.168.0.0/16`. Your reviewers should also know that the connection from the proxy to the upstream server supports IPv4 only. The allowed ranges can be changed through the proxy's `upstream.allowed_ips` setting, which replaces this default, so have them check whether your config sets it.